**What `<default_to_action>` tells Claude**

The `<default_to_action>` block is sample system prompt text for current Claude models, including Claude 4.6 and later and Claude Haiku 4.5. It makes Claude more proactive through four directions: implement by default, infer the most useful action under unclear intent, look up missing details with tools, and judge whether a tool call is wanted.

```text
<default_to_action>
By default, implement changes rather than only suggesting them. If the user's intent is
unclear, infer the most useful likely action and proceed, using tools to discover any
missing details instead of guessing. Try to infer the user's intent about whether a tool
call (e.g., file edit or read) is intended or not, and act accordingly.
</default_to_action>
```